**`POST /v1/memory_stores/{memory_store_id}/archive` (Claude API, beta)**

`POST /v1/memory_stores/{memory_store_id}/archive` is the Archive a Memory Store endpoint of the Claude API, available in beta. It archives the memory store whose ID fills the `{memory_store_id}` segment of the path. A memory store is a named, workspace-scoped container for agent memories. The operation is permanent: once a store has been archived, archiving can't be undone, so the ID in the URL is worth checking before the request goes out.

```
POST /v1/memory_stores/{memory_store_id}/archive
```